Prices vary by model, so the figure a user approves before a paid run of the Tamberwick Home support-desk eval is given as a token count and not as a sum of money. That count is also partial, since Claude Code's own usage as it reads and edits is excluded and only the eval runs are included. These are the limits that the single-agent-loop-kit runbook states for its token estimates.